# Worked example: a large-context session with visible thinking (Python Agent SDK)

A developer wants a Python Agent SDK script to review a large repository. The session needs a 1M-token context window, and the developer wants thinking content in the output.

**Step 1: get the window through the model.** The `model` field of `ClaudeAgentOptions` offers two routes. One is a model that has the 1M-token window by default, such as `claude-opus-5-5`. The other is the `[1m]` variant of a model that has one, such as `claude-opus-4-6[1m]`. The developer picks `claude-opus-5-5` and notes that its sessions compact near 400K tokens by default.

**Step 2: request the thinking text.** On Claude Opus 4.7 and later, the API defaults the thinking `display` field to `"omitted"`. Thinking content reaches `ThinkingBlock` outputs when `display` is set to `"summarized"`, so the developer sets it.

**Step 3: write the configuration as a dict literal.** This is the recommended style for the `thinking` option, and it needs no import of a config class. The same style for a fixed budget reads `ClaudeAgentOptions(thinking={"type": "enabled", "budget_tokens": 20000})`. Constructor style also works: `ThinkingConfigEnabled(type="enabled", budget_tokens=20000)`, imported from `claude_agent_sdk`, produces a plain `dict`. This script uses the `adaptive` type, in which Claude decides when to think.

```python
import asyncio
from claude_agent_sdk import query, ClaudeAgentOptions


async def main():
    options = ClaudeAgentOptions(
        model="claude-opus-5-5",
        thinking={"type": "adaptive", "display": "summarized"},
    )

    async for message in query(prompt="Review this repository", options=options):
        print(message)


asyncio.run(main())
```